Reza administers Windows PCs for a retail chain and is about to reverse a restore of a buyer's Claude storage. He asks her to preserve her skills first. She replies that her **Skills** menu has no way to save, upload or edit anything.

This is what Claude for M365 shows when an organization turns off skill authoring, for example with `skills.authoring` in `disabled_features` or on the Enterprise Admin Console's Office Agents page. With authoring off, the menu offers none of **Save to claude.ai**, **Upload skill** or **Edit skill**, so the buyer can't use them to keep her skills.

Reza's safeguard is on disk. Undoing the swap moves the swapped-in folders, those starting with `https_pivot.claude.ai_0` and not ending in `.bak`, out of the Office folder. He keeps those moved folders instead of deleting them, and he treats them as a secret.